Will the agent pause for approval before every command? The developer of an aquarium water-test tracker would like hers to get on with the work during local experiments. On self-hosted Claude Managed Agents, the starter agent file behaves that way. Under `tools`, it lists the type `agent_toolset_20260401`:

```markdown
---
name: Quickstart agent
model: claude-opus-5-6
tools:
  - type: agent_toolset_20260401
---

You are a helpful assistant.
```

Saved as `quickstart-agent.md` and created with `ant apply --yes quickstart-agent.md`, this definition gives the agent the built-in tools and permits it to run them without asking her first. She can, for example, tell it to run `hostname` with the bash tool and simply read the answer.

Because nothing prompts her, the choice of machine matters. The Docker Compose stack is for development only, and agent tools run in containers on the Docker host, so that host should hold nothing she needs to protect.